**Q: I develop entirely on a Mac. How do I declare which operating systems my Claude Desktop extension supports, and can I skip Windows testing?**

Declare them in the `compatibility` section of `manifest.json`, the required metadata file inside your MCP Bundle (MCPB, the `.mcpb` archive that Claude Desktop installs). Claude Desktop runs on two platforms: macOS, identified as `darwin`, and Windows, identified as `win32`.

Don't skip Windows. Test the bundle on both platforms even if you primarily develop on one of them. For details on platform and runtime requirements, see the compatibility section of the MCPB manifest spec, which lives in the `modelcontextprotocol/mcpb` repository on GitHub.